**An audit that searched only for API keys**

Before a release, a music-lesson marketplace scans its sandbox code for API keys and finds none, so the team marks itself unaffected. The code, which runs in a `limited` cloud sandbox on Claude Managed Agents (beta, header `managed-agents-2026-04-01`), authenticates with a Claude API access token instead. One module also uses a Claude credential from a partner organization.

The audit missed both. Claude API access tokens fail in the same cases as API keys. A token from the session's organization gets 400 when it creates a session, for example, and already gets 403 when it creates a memory. Other Claude credentials from another organization also fail on every restricted call.

The team should audit by call, not by credential type, and move each restricted call out of the sandbox. Errors that don't already apply arrive in stages from December 14, 2026.